**Q: 64,000 to 128,000 `max_tokens`: measurable gain or not?**

The measured gain is in cut-offs. On Anthropic's internal repository-task benchmark (one attempt per task, default effort on the Messages API, list prices), a 128,000 cap ended no attempts for either model tested.

Claude Fable 5.2 had 2% of attempts cut off at 64,000; at 128,000 it solved 78.2% of tasks at $24.52 USD per solved task, against 77.4% at $24.42 USD.

Claude Opus 5.5 solved 68.9% at $5.94 USD with 128,000, below its 75.6% at 64,000. It had no cut-offs at either cap, so the cap does not explain that difference. Each of these results is a single run. Choose 128,000, the maximum, when one cut-off attempt is costly.